**Q: Biggest risk to a roadmap, per Anthropic's product-management plugin?**

Dependencies. The plugin's roadmap-update skill says so in one of its tips: "Dependencies are the biggest risk to roadmaps. Surface them explicitly." A dependency is something a roadmap item needs before it can proceed, such as infrastructure work from another feature, work from another team, a vendor or third-party integration, research results, or an earlier feature that must ship first. Because the skill ranks these as the top risk, it tells Claude to bring them into the open when working on a roadmap instead of leaving them implied or unstated.